`createReevaluation` in TRES Finance has a side effect: besides recording the reevaluation, it creates a manual transaction that represents the adjustment in the ledger. The tres-cost-basis skill for Claude Code tells Claude to always confirm with the user before creating a reevaluation and to inform them about this transaction. Deleting the reevaluation with `deleteReevaluation` also removes the associated manual transaction from the ledger.

```graphql
mutation DeleteReevaluation($reevaluationId: Int!) {
  deleteReevaluation(reevaluationId: $reevaluationId) {
    status
  }
}
```